**Does a pre-warmed cache entry last all day?**

*I send one `max_tokens: 0` warm-up call to the Claude Messages API at deploy time. That keeps my system prompt cached until the next deploy, right?*

No. An entry written by a pre-warm request is still subject to the prompt cache's TTL (time to live, the period before an entry expires). The default TTL is 5 minutes, so a single call at deploy time won't help a user who arrives much later. To keep the default cache warm, schedule a fresh pre-warm request at least once every 5 minutes. If the gaps between your users' requests are longer than that, switch to the 1-hour cache duration (`"ttl": "1h"`) instead.